**I was told only an `sk-ant-admin01-...` key can read Claude usage reports. Could our nightly job use a service account key?**

It could. A Console Admin API key is just one of the credentials that the legacy Usage and Cost API accepts. A service account key also authenticates, and so does a personal key, provided that the key is scoped to the organization. Such a key has the permissions of whoever it belongs to: the service account for a service account key, the user for a personal key. Check those permissions before you schedule the job. Check the scope too, because a key restricted to a single workspace won't work with these Admin API endpoints. All of this applies to Claude Console organizations.